**How much detail belongs in the task prompt of an eval case for a Claude agent? I can't tell whether mine say too little or too much.**

Both mistakes are possible, so check each case for each one.

A case is under-specified when something required is left unstated: an output, a filename or a format. If the grader looks for a particular file and the prompt never names it, the case has this problem.

A case is over-specified when the prompt is a step-by-step recipe. With every move spelled out, nothing remains for the model to decide.

Aim between the two. State every output, filename and format that passing depends on, and leave the decisions about how to get there to the model.